The Outbound IP addresses list is the one to use when setting up IP address allowlisting for Claude Security, the beta vulnerability scanning capability on Enterprise plans. It matters for teams on GitHub Enterprise Server or another Git provider: their instance must allow inbound traffic from the listed addresses, because that is how Claude Security reaches the repositories it scans.